**`dispatcher.retentionDays`**

`dispatcher.retentionDays` in `cma-values.yaml` lets the dispatcher of self-hosted Claude Managed Agents on Kubernetes, the component that manages sandbox pods, delete a session's volume once its sandbox has been stopped for the given number of days. It targets sessions that nobody archives. The chart's default of `0` turns the behavior off.

```yaml
dispatcher:
  retentionDays: 7
```

After a deletion, the session's next sandbox starts without the earlier `/workspace` files, except for new clones of its repositories.